**Order of deletion: chats, then the classic project**

Chats go first and the project goes last when removing a classic project (one where `is_coordinated` is `false`) with the Claude Compliance API. Reversing the order makes `DELETE /v1/compliance/apps/projects/{project_id}` fail with a 409:

```text
The "claude_proj_01KGp4eZNug9ri4kE35RSppq" project cannot be deleted as it has chats attached to it. Delete or detach all chats, and try deleting the project again.
```

Once every attached chat is removed, retry the project call. The endpoint for removing a single chat is `DELETE /v1/compliance/apps/chats/{claude_chat_id}`.